**Read-only in one Bundle doesn't block writing**

Suppose a Claude Tag session has two Bundles. One lists `acme/billing` as read-only, and the other lists it with write access. The session can write to `acme/billing`, because a single write grant is sufficient and a read-only grant doesn't cancel it. When tracing where the grant comes from, include the Bundles that Claude Tag manages, such as the Slack channel's own Bundle. In the Claude Tag API, a beta open only to Claude Enterprise organizations, the write grant sits in a Bundle's `repositories` list and the read-only grant in `read_only_repositories`.